**Worked example: one comment through the diff review template**

This example follows a single comment through the code in the playground skill's diff review template (playground plugin, anthropics/claude-plugins-official). The line under review stores its metadata in four data attributes:

```html
<div class="diff-line addition"
     data-line-id="0-1-5"
     data-file="src/utils/handler.py"
     data-line-num="45"
     data-content="subagent_id = tracker.register()">
```

Clicking the line opens a textarea below it. Each diff line has a unique identifier, here `0-1-5`. The selection function first deselects the previous line and closes the active comment box, then selects the new line and activates its box:

```javascript
const comments = {}; // { lineId: commentText }

function selectLine(lineId, lineEl) {
  // Deselect previous
  document.querySelectorAll('.diff-line.selected').forEach(el =>
    el.classList.remove('selected'));
  document.querySelectorAll('.comment-box.active').forEach(el =>
    el.classList.remove('active'));

  // Select new
  lineEl.classList.add('selected');
  document.getElementById(`comment-box-${lineId}`).classList.add('active');
}
```

Suppose the reviewer types "Rename this variable". The Cancel button would discard the text; Save persists it:

```javascript
function saveComment(lineId) {
  const textarea = document.getElementById(`textarea-${lineId}`);
  const comment = textarea.value.trim();

  if (comment) {
    comments[lineId] = comment;
  } else {
    delete comments[lineId];
  }

  renderDiff(); // Re-render to show comment indicator
  updatePromptOutput();
}
```

The trimmed text is non-empty, so it is stored in `comments` under the line's identifier. An empty value would have removed the entry instead. The re-render puts a badge on the line to show that it has feedback, and the prompt refresh reads the file, line number and content from the element's attributes to produce:

```
Code Review Comments:

📍 src/utils/handler.py:45
   Code: subagent_id = tracker.register()
   Comment: Rename this variable
```

Before any comment existed, the panel showed "Click on any line to add a comment...". A button in the prompt panel copies all comments to the clipboard.